Resuming a subagent in Claude Code starts a new run of that agent under the same agent ID. Because a new run has begun, the status you see changes: a subagent that had already failed or completed shows as running again. The change is visible in the task list and also in the task events of the Agent SDK.